Developers who need their Claude API code moved to API version `2026-10-21` can have Claude Code handle the migration. Anthropic's coding tool gained a dedicated command for this in version 2.1.307, listed among that release's additions in the Claude Code changelog. The command combines the `/claude-api` skill with the argument `api-version`, and is typed as `/claude-api api-version`.